**Q: After refreshing a Claude Linked billing token, what comes back? And can I keep using the old access token until its hour is up?**

Switch promptly, because the earlier access token stops working within a few minutes of the refresh. In Linked billing (Claude Platform OAuth beta), a successful refresh at `https://auth.claude.com/v1/oauth/token` returns a new `access_token` and a new `refresh_token`. Their lifetimes come in seconds: `expires_in` for the access token and `refresh_token_expires_in` for the refresh token. The new refresh token replaces the one you sent, so it is the one to use next time. Store it, along with both expiry times, before you begin calling Claude with the new access token.